An office manager at a veterinary group has been asked to prepare a job offer, but she has only half the information. She knows the position and the clinic, while the pay is still unsettled. She wants to know what to gather first.

The `/draft-offer` command in Anthropic's HR plugin (`human-resources`, in the `knowledge-work-plugins` repository) asks for six inputs:

- role and title
- level, such as Junior, Mid, Senior or Staff
- location
- compensation: base salary, equity, and a signing bonus if applicable
- start date
- the hiring manager whom the new hire will report to

The gaps need not stop her. For a user who lacks some details, the skill tells Claude to help think them through: "If you don't have all details, I'll help you think through them."